Not every repository in the Model Context Protocol (MCP) project takes pull requests, so it pays to check before writing code for an SDK or tool. Some MCP tools limit outside input to issues, which means a person who finds a problem files an issue and stops there. The ones with this issues-only rule are Inspector and the reference servers.